**Suppose "resolved" reaches my server before "opened" for the same Claude user profile. How should the handler cope?**

Ignore arrival order and ask for the current state. User profile events in organization webhooks (Claude API beta, with delivery of these events not live) might come late or out of sequence. Whichever event arrives, take its `data.id`, the profile's ID, and retrieve the profile:

```
GET /v1/user_profiles/{id}
```

The equivalents are `client.user_profiles.retrieve()` in the Python SDK, `client.userProfiles.retrieve()` in TypeScript, `client.UserProfiles.Get()` in Go, and `ant user-profiles retrieve` in the CLI.

Base your decision on what the profile shows at that moment, and a late "opened" event won't make you restrict someone whose action has ended. If the retrieval returns a `404`, the profile was deleted.